How does a board game café's booking bot hand Claude every table-reservation action that its MCP (Model Context Protocol) server offers, without naming them one by one? The bot is written in Go and already holds an open `session` to the server.

The answer is a short loop that feeds the Claude API Go SDK's tool runner, a beta feature that automates the tool use loop. Range over `session.Tools`, convert each entry with `mcp.NewBetaTool` from `github.com/anthropics/anthropic-sdk-go/v2/mcp` (installed with `go get`), and collect the results:

```go
var tools []anthropic.BetaTool
for mcpTool, err := range session.Tools(ctx, nil) {
    if err != nil { log.Fatal(err) }
    tool, err := mcp.NewBetaTool(mcpTool, session)
    if err != nil { log.Fatal(err) }
    tools = append(tools, tool)
}
runner := client.Beta.Messages.NewToolRunner(tools, anthropic.BetaToolRunnerParams{BetaMessageNewParams: params, MaxIterations: 5})
```

`params` is the bot's `anthropic.BetaMessageNewParams`, holding the model (such as `claude-opus-5-6`), `MaxTokens` and messages. Keep `session` open until the runner finishes.